**Q: Who sets up workload identity federation for Claude Security in GitHub Actions, and where does it start?**

An organization admin does it in the Claude Console. Federation lets the Claude Security Plugin's action authenticate with no secret kept in the repository. Decide on a workspace first: the plugin's CI guide recommends a standalone workspace for this job alone, with a monthly spend limit, rather than sharing the Default Workspace. Then open **Settings** → **Workload identity** → **Connect workload**. For the issuer, choose **New provider** → **GitHub Actions**, or choose **Registered issuer** if that tile reads **Registered**. At the target step, choose **New account** and give the service account a name.